**Q: Our HTTP client is on TLS 1.2 and lacks P-384. I can either turn P-384 on or move to TLS 1.3. Does it matter which?**

Choose TLS 1.3. Anthropic's announcement of December 18, 2026, which said that the TLS certificates for the Claude API, Claude Console, and claude.ai were changing to P-384 keys, listed both fixes for a client or proxy that uses TLS 1.2 without P-384, and it marked TLS 1.3 as the recommended one.

The same announcement stated that the Claude API will require TLS 1.3 in the future. Enabling P-384 on TLS 1.2 handles the certificate change, but you would still have to move to TLS 1.3 later. Either way, the instruction was to make the change now.